**Seeing what behavior a change altered**

A score can show that a Claude-powered app moved on an eval case without showing how. In hill-climbing (`/claude-api hillclimb`, a loop of edits and eval reruns), the analyzer that proposes changes finds out by comparing transcripts of the same case and repetition from different rounds. By round 3 it can set `v2/traces/case_17_rep0.json` beside `baseline/traces/case_17_rep0.json` and read the differences. This works because transcripts are kept separately for every round, a file for each repetition, inside that round's `traces/` directory.